**What Infor M3 does not give Claude for Manufacturing**

Infor M3's item record holds no revision field, according to the ERP-scope reference of Claude for Manufacturing, so the part revision is either the item-ID suffix or on the drawing. Standard cost is not available from M3 to the plugin either. The cost read order is therefore recorded as last purchase price from purchase order lines, then a supplied cost, and standard cost goes on the gaps list. Onboarding also asks what unit the plant's work centers report setup and run time in. Operation times are not costed until that unit is recorded.